# Decision guide: where to place a lock in Claude for Government Config

A lock keeps levels lower in the Config chain from changing a setting. The action is the same at all three places that allow it: expand the setting, pick **Must use this value** and save, and lower levels see **Locked by** your level. The reach differs by place. Settings that only a tenant administrator can set need no lock at all.

**Everyone in the tenant must have the value.** Lock it on the tenant Config page. No organization can edit the setting afterward, and it is also read-only for tenant-wide group settings and organization group settings.

**One directory group must have the value in every organization.** Lock it as a tenant-wide group setting. The people to whom that group's settings apply receive the locked value even when their organization chose something else, and organizations can't set their own value for the group while the lock lasts. Their colleagues in the same organizations are untouched.

**One group inside one organization must have the value.** Lock it as an organization group setting, which reaches the people that group's settings apply to. Just three lists are lockable at this level: **Allowed connectors**, **Approved plugin sources** and **Blocked plugin sources**.

## The limit shared by both group options

Neither kind of group lock holds a person on that group's settings. A member who also belongs to a higher-priority group with any configuration gets the higher-priority group's settings, and the lock doesn't apply to that member. When the value has to reach every person regardless of group membership, the tenant Config page is the place for the lock.